**`request_uri`: what happens once it is stale**

`request_uri`, which comes from the pushed authorization request (PAR) endpoint in Claude Platform OAuth (beta), lasts 10 minutes and works once. After it expires or has been used, `auth.claude.com` shows the person an error page and leaves the browser there, with no redirect to your app. The way forward is to start over with a fresh pushed authorization request, in which your back end sends the authorization parameters to `https://auth.claude.com/v1/oauth/par`.